A non-session work item that reaches a self-hosted Claude Managed Agents container gets ignored and force-stopped without any check written by you, provided the SDK's single-item method is handling it. That same method can be invoked with nothing passed in when the container belongs to `ant beta:worker poll --on-work`, since environment variables fill in the IDs, the environment key and the per-session secret. The method is `EnvironmentWorker.handle_item()`, also spelled `.handleItem()` or `.HandleItem()`.